Access tokens became the credential to use for sensitive actions in a Claude Console organization on January 7, 2027. From that date, API keys by default could no longer carry out such actions, of which inviting members is one example. An exception exists: for most organizations whose keys had recently performed sensitive actions, Anthropic enabled a setting that keeps allowing it, and that setting also lets API keys manage admins.